A 200 status from the Claude API's beta telemetry destination test endpoint does not show that the OpenTelemetry destination accepted the test span. `POST /v1/organizations/telemetry_destinations/{destination_id}/test` returns 200 even when the destination did not answer with a 2xx status. A caller learns the outcome from the `result` field: the type `success`, or the type `failure` accompanied by the reason in `error`. That field's type is named `BetaTelemetryDestinationTestResult`.